Thinking blocks from Claude Fable 5.2 become invalid when a turn that precedes them is edited. A harness can cause this while tidying history, for example by dropping an old progress reminder or rephrasing it before the next request. To keep later thinking valid, the harness resends every reminder unchanged in `messages`. The rule covers reminders sent as turn-scoped system messages, the beta feature set with `clear_at: "next_user_message"` under the `mid-conversation-system-clear-at-2026-08-21` header.